**Using Claude for Word with an old .doc file**

*I dug out an old agreement saved as a .doc. My Word version is current, so I figured the Claude add-in would handle it like any other Word file. Am I missing something?*

The file format is the obstacle. Claude for Word, the Claude add-in for Microsoft Word, does not support legacy `.doc` files, even when the Word build itself is a supported one. Save the document as `.docx` first, then work with Claude in the `.docx` version. From there you can use the add-in's regular features, such as asking questions with clickable section citations or editing a selected passage.